Time spent refining the phrasing of a request pays off less than time spent gathering documents, because the reading material largely decides the quality of Claude's analysis. For an analyst evaluating a biotech company, gathering means collecting PDFs of the 10-K, the 10-Q, the proxy, the clinical trial protocol and the patent filings. Attach the whole five-document set together in a single message, then send the prompt. This set is the context Claude requires for biotech due diligence.